`IZoomVideoSDKChatMessage` is the chat message object that a Zoom Video SDK for Windows app receives in the `onChatNewMessageNotify` callback. The Zoom plugin's Windows API reference gives it seven methods covering the ID, the sender, the receiver, the text, the time and two flags:

| Method | Returns |
|---|---|
| `getMessageID()` | `const zchar_t*` |
| `getSendUser()` | `IZoomVideoSDKUser*` |
| `getReceiverUser()` | `IZoomVideoSDKUser*` |
| `getContent()` | `const zchar_t*` |
| `getTimeStamp()` | `time_t` |
| `isChatToAll()` | `bool` |
| `isSelfSend()` | `bool` |